Someone who makes a mistake, takes responsibility, apologizes to the people affected and learns from it is showing one kind of behavior that the Claude Code Action community counts as positive. Others are empathy and kindness, respect for opinions, viewpoints and experiences that differ, offering constructive feedback and accepting it gracefully, and attention to what serves the overall community as well as oneself. These examples come from the "Our Standards" part of the Code of Conduct in Anthropic's GitHub repository anthropics/claude-code-action.